**Q: I'm new to this and reading through tinyshop in Anthropic's cookbook repo. What's supposed to stay true about orders when the code edits them?**

The "Orders" heading in the `RULES.md` of tinyshop, the sample shop in the claude-cookbooks `pr_review` example data, sets several requirements. Each order owns its data, so changing one order never changes another. When line items are merged, no quantity may be lost. Every change of an order's status must write exactly one audit entry, and that entry names who made the change, so a missing entry and a duplicate entry both break the rule. The same heading also requires that a line's quantity be at least 1 and that its unit price never be negative.